**My Claude Agent SDK agent needs some standing instructions it always starts with. Is there a file it picks up on its own?**

There is: CLAUDE.md. The Claude Cookbook tutorial "The chief of staff agent" (September 12, 2025) describes CLAUDE.md files as persistent memory and instructions for an agent. If one is present in the project directory, Claude Code automatically reads it and incorporates its context when the agent is initialized.

In the tutorial's Python example, the file lives at `chief_of_staff_agent/CLAUDE.md`, and `ClaudeAgentOptions` is given `cwd="chief_of_staff_agent"` along with `setting_sources=["project"]`. One caveat applies: CLAUDE.md supplies context and guidance rather than hard constraints on data sources, so the agent may still read more detailed files such as CSVs.